**Claude Opus 4.5 and Claude Opus 4.6 on images, extraction and video**

Claude Opus 4.5 and Claude Opus 4.6 outperform earlier Claude models at two kinds of visual work: image processing and data extraction. The advantage is most pronounced when the context contains multiple images rather than one. Video falls within reach as well, on one condition: the developer breaks the video up into frames, and the model analyzes those frames as images.